A startup founder is filling out a supplier list for a prospective customer. Beside each supplier there is a dropdown for SOC 2 with three options: Type I, Type II, or both. Her product calls the Anthropic API, and she was about to pick one option by guesswork.

The correct choice is both. Anthropic maintains SOC 2 Type I and SOC 2 Type II credentials for its commercial products, which include the Anthropic API and Claude for Work. Because her product uses the API, it relies on one of the commercial products that the statement names. Consumer products such as Claude Free, Pro and Max are covered separately.

If the customer follows up and wants to see documents, the founder can visit Anthropic's Trust Portal, where copies of Anthropic's compliance documentation can be requested.